About 80% of the technical work carries over from one process to the next. That finding, reported in Anthropic's case study, changed how MVB Bank built its automations, which it calls digital workers. The bank had started with a standalone tool serving a single process in loan operations. Given the overlap, MVB rebuilt its document-reading worker on Claude, with the goal of reusing it and applying identical governance in each place it runs.